An organization owner in Claude for Government may want membership in a directory group to set a person's seat tier and role automatically. Groups reach the product through SCIM directory provisioning, and all of the groups synced to the tenant are available to pick from, though the resulting mappings affect nobody outside the owner's own organization. The place to pair a synced group with a seat tier or a role is the Group mappings page of the organization admin portal.